**Code review: is my hand-written stream accumulator needed?**

A teammate flagged my helper. It appends text fragments to a list, buffers tool input pieces, and copies usage out of events while streaming from the Claude API in Python. I thought every streaming client had to do that.

**Answer:** Your teammate is right if you use `client.messages.stream()`. With that helper, the Python SDK assembles the text, the tool inputs and the usage into the final message, so you shouldn't collect them from events yourself. Delete the buffers and read the assembled result inside the `with client.messages.stream(...) as stream:` block:

```python
final_message = stream.get_final_message()
```

Iterating over events remains useful for showing output live. The exception is the low-level form, `client.messages.create(..., stream=True)`, which returns the raw event iterator and does no final-message accumulation for you.